Researchers who keep re-explaining their project to Claude, want a weekly report on new papers in their field, or need to know if a newly released model handles their work better can build a tool for each need: a workspace that holds their research context, a paper-finding agent, and a benchmark of five tasks. All three are built in AI Fluency for Scientists, a Claude Academy course in beta.